# Code review: a script that runs `/code-review` with `claude -p`

A teammate proposed this shell script, which runs Claude Code's `/code-review` command in non-interactive mode:

```bash
# Also makes high effort and 10 findings my defaults
export CLAUDE_CODE_DISABLE_BACKGROUND_TASKS=1
claude -p "/code-review high --max-findings 10" > review.txt
```

**Comment 1: the header comment is wrong about effort.** When you type no level, `/code-review` reuses the last one from `low` through `max` that you typed, or the session's current effort if you never typed one. A level passed in a `-p` run doesn't update that remembered value. To change it, type `/code-review high` in an interactive session.

**Comment 2: it is also wrong about the limit.** Later reviews normally keep a typed `--max-findings` value until you pass `--max-findings default`, but a value from a `-p` run isn't remembered. Here the 10 applies to this run only. The flag needs Claude Code v2.1.288 or later.

**Comment 3: the `export` line isn't needed for the review to finish first.** With `-p`, as with the Agent SDK, the review already runs in the foreground: Claude Code waits for a local review and includes the findings in the response. Setting the variable to `1` also forces the foreground, and it turns off other background task features as well.

**Comment 4: expect labeled exceptions in `review.txt`.** From v2.1.347, a `claude -p` review below `max` effort on Fable models or Claude Opus 5.5 or later hides nits (minor issues) and pre-existing bugs. One still appears if Claude marks it as a security problem or a `REVIEW.md` violation. With text or JSON output, such a finding is marked in the reply text with a `category` of `security` or `review-md`.